Jun, a bioinformatics student, had two entries in Claude Desktop on Windows for the same lab server. He removed one to clear the stored password, and the other entry still signs in without asking.

Removing an SSH connection in Claude Desktop also deletes its saved password, with one exception: the password stays if another connection in the app has the same **SSH host** and **SSH port**. Jun's two entries match on both fields, so the password was kept.

He can delete it directly. In the environment picker, he hovers over the remaining connection, clicks its gear icon, clicks **Edit connection…** if it appears, and clicks **Forget** next to **Password saved**. Removing the last connection with that host and port also deletes the password.